On rare occasions, the output of a Claude Messages API request fails to match the developer's schema. The API flags this by setting `stop_reason`, the field that explains why generation ended, to `"schema_enforcement_failed"`. An application that sees this value throws the response away, and any tool calls inside that response must not be executed.